Resizing a sweater pattern across eight sizes is heavy arithmetic, so a knitting app shows a reasoning counter while Claude works. It streams with `display: "summarized"` and the `thinking-token-count-2026-05-13` beta header. On Claude Sonnet 5.6 the counter climbs. When a tester selects Claude Opus 5.5, it stays at zero.

The header adds `estimated_tokens`, an approximate count of reasoning tokens, to the Claude API's `thinking_delta` stream events, but availability turns on both the model and `display`, the setting for what thinking blocks show:

| Model | `display: "summarized"` | Any other `display` value |
| --- | --- | --- |
| Claude Opus 5.6, Claude Sonnet 5.6 | Estimates | Estimates |
| Other models | No estimates | Estimates |

For Claude Opus 5.5, the developer either hides the counter and keeps summaries, or chooses a different `display` value and keeps the counter. Only Claude Opus 5.6 and Claude Sonnet 5.6 offer both in one request.